On-device completion in Sign in with Claude (beta) moves the start of the flow and the callback into the app that waits for the result. The app creates and stores `state`, `nonce`, and the PKCE code verifier, then opens the authorization URL in a browser. It receives the callback itself and checks `state` and `iss` there. For a confidential client, the values go directly in the URL: a pushed authorization request (PAR), which sends them to `auth.claude.com` ahead of the redirect, needs the client assertion, and the app doesn't hold it.